An added host, in a Claude Enterprise MCP tunnel on Docker Compose, uses its first host's certificate authority (CA). In the fingerprint record made before removing an install, it therefore gets each fingerprint of the first host whose certificate it uses. An install partway through a CA replacement gets the old fingerprint from your records plus any new one printed. Also record a CA still served after a return to the old CA, or by an install that prints nothing.